A single-cell researcher has raw reads in one folder, processed objects in another, more files in cloud storage, and code in an online repository. Her machine also restarts for updates, and she hates rebuilding her working state afterward.

Claude Science, Anthropic's research app, addresses both problems. Once it is installed, its agents can be pointed at any local folder, including ones holding FASTQ files, AnnData objects, and Seurat objects. They connect natively to S3, GCS, GitHub, and institutional literature access, which covers her cloud files, her code, and her papers. Conda and pip environments are managed per specialist. Sessions, kernels, and artifacts persist across reboots, so after the next restart she can return to the work as she left it.